**Only two dates are valid in the refusal-fallback beta value**

The Claude API recognizes `2026-06-01` and `2026-07-01` at the end of a `server-side-fallback-*` beta value, and responds with a 400 to every other one. Which date to send depends on the request body. A list of model objects can use either date. The string `"default"` needs the July value, `server-side-fallback-2026-07-01`. Both shapes belong to the same beta parameter for retrying declined requests, `fallbacks`:

```json
"fallbacks": [{"model": "claude-opus-4-8"}]
```

```json
"fallbacks": "default"
```